The launch-your-agent skill from Anthropic builds the worker, meaning the agent itself on Claude Managed Agents. How the founder or the founder's users talk to that worker afterwards is a separate, deliberate choice. Interview question Q8 captures it, and it is written into NEXT-DIRECTIONS, the version plan. The three options are terminal-only, an internal surface and productized. For a solo founder, the skill treats terminal-only (scripts, `ant` and the Console) as legitimate and complete.